**Q: Short break coming up. Can I fit in the "try it" lesson on next token prediction at Claude Academy, and where does it sit in the course?**

It should fit, since the lesson is listed at 5 minutes. Its full title is "Try It Out: Next Token Prediction", and it is Lesson 5 of 13 in the Claude Academy course "AI Capabilities and Limitations". The lesson just before it is "Next Token Prediction", which covers the same topic and shares a section with it. The lesson just after it is "Knowledge", which starts the next topic section of the course.